The data science team at an insurance firm needs its own Claude Code configuration, separate from everyone else's. Tomás, who administers the organization, wants to see what the team has now and then give it new settings.

In the beta Claude Code Managed Settings API, each RBAC Group (a group that organization members belong to) has its own path, keyed by `rbac_group_id`. Tomás reads the team's current managed settings with:

```
GET /v1/organizations/claude_code/managed_settings/rbac_groups/{rbac_group_id}
```

He writes new ones with:

```
POST /v1/organizations/claude_code/managed_settings/rbac_groups/{rbac_group_id}
```

The POST creates the group's Claude Code managed settings when it has none and replaces them when it already has some, so the same call serves both cases. If the group has no settings yet, the API defines a 404 error for that state, `rbac_group_managed_settings_not_found`.